A script that sets a download deadline by adding 29 days to a batch's finish time will pick a date that is too late. Claude's Message Batches API measures the period from creation instead, so a batch that took 20 hours to process has already lost those hours. After the period closes, downloads are unavailable, and Anthropic's data retention policy governs the results. The timestamp to use is `created_at`, not `ended_at`.